Before drafting an investment committee memo, Claude needs to know which company is the target. If the user has passed a company name, Claude is told to work with that name; otherwise it is told to ask the user for the target and the available materials. This rule belongs to the `ic-memo` command in the private-equity plugin of Anthropic's anthropics/financial-services repository, whose argument hint is "[company name]". The command words it as follows:

```
If a company name is provided, use it. Otherwise ask the user for the target and available materials.
```